**Zero data retention and Claude Managed Agents**

Zero data retention (ZDR) is not available for Claude Managed Agents (beta), and that includes GitHub access, the feature that mounts repositories in a session. One exception exists: self-hosted Managed Agents under Legacy ZDR. Sessions in Managed Agents are stateful resources, and a session's transcript persists until you delete it.